The head of a research desk receives a draft first report on a logistics company with four risks listed and one-line notes on the executives, and she suspects it is too thin. The Analysis Depth items in the quality checklist of the initiating-coverage skill, part of the equity-research plugin in Anthropic's anthropics/financial-services repository, give her concrete measures. An initiation report needs a comprehensive business model analysis and a detailed competitive assessment. It must analyze 3-5 years of financial trends. It must identify and quantify 8-12 risks. The management team must be analyzed at 300-400 words per executive. By these measures the draft is short on two counts: it needs at least four more risks, each quantified, and each executive note has to grow to 300-400 words.